A training manager runs nearly the same workshop in a new city every quarter. Rebuilding the sign-up form, room layout and reminder emails from nothing each time seems wasteful, and he asks whether Claude can work from copies of what already exists.

The RSVPify connector lets Claude act in the RSVPify event operations platform, and its Claude marketplace listing names tools for cloning, which means copying. They include:

```
clone_block
clone_campaign
clone_event
clone_form
clone_seating_chart
clone_section
```

Each name states what it clones: a block, a campaign, an event, a form, a seating chart or a section. For the manager's workshop, `clone_event` is the name that refers to a whole event, while `clone_form`, `clone_seating_chart` and `clone_campaign` refer to the individual pieces he mentioned. He makes the request in conversation with Claude once the connector is added.